**Q: Finance wants a cost forecast for moving from Claude Sonnet 4.6 to Claude Sonnet 5.6. I multiplied last month's token counts by the new price. Good enough?**

No, because last month's counts won't hold. The tokenizer is what splits text into tokens, and Claude Sonnet 5.6's tokenizer produces about 30 percent more tokens for the same text, depending on the content. The price per token is lower than on Claude Sonnet 4.6, but you'll be paying for more tokens, so redo the estimate.

Revisit `max_tokens` as well (`maxTokens` in the Java and PHP SDKs, `MaxTokens` in C# and Go), since the same output now takes more tokens. The same increase applies when migrating from Claude Sonnet 4.5, Claude Sonnet 4 or Claude Haiku 4.5.